**What decides whether I get readable advice?**

*On the Messages API, one advisor model gave me text and another didn't. Same story in Claude Managed Agents sessions? And does the text version include its thinking?*

Same story: readability is the advisor model's policy, mirroring the result variants of the Messages API advisor tool. A model that returns plaintext there delivers readable text content in a session; a model that returns redacted results delivers `[{"type": "redacted"}]`.

Pairing rules limit the choice. A plaintext advisor such as `claude-opus-4-8` is valid only when the agent's model is `claude-opus-4-8` or below. Agents on Claude Opus 5 and later, Claude Sonnet 5.5 and later, Claude Fable 5.1 or 5.2, or Claude Mythos 5.1 or 5.2 pair only with redacted advisors.

Advisor thinking is never surfaced under either variant. Managed Agents is in beta.